A per-case LLM auditor reviews eval cases with a model, one case at a time. Every case in the eval for a Claude API application is sent to a separate, isolated model call carrying a tight audit prompt, each call yields a structured verdict, and the verdicts are then aggregated. This third tier of the case-set audit is meant for sets beyond a few hundred items. The cost is roughly N cheap-model calls for N cases, so whoever runs it should state the estimate and ask the user first.